**Ways not to deliver a key to the Agent Proxy VM**

Several convenient methods are ruled out when setting up Claude Code's self-hosted Agent Proxy (public beta):

* passing the secret on a command line or pasting it into chat
* sending it through `tee` or a cloud run-command service
* entering it at an SSH or `sudo` password prompt
* reading it in a shell or script that has `set -x` or any other tracing enabled

The accepted method is typing or pasting it yourself, in your own terminal, at a no-echo prompt that writes to a file on the VM readable by the proxy's account alone. The secret these rules protect is the Agent Proxy key.